Earlier delivery in exchange for no validity guarantee is a trade that a latency-sensitive application on the Claude API can choose to make. When a tool takes a big parameter such as a whole document, the client can be sent the input as Claude produces it, which cuts the delay before the first piece shows up. The price is input that has been neither buffered nor validated by the API and may fail to parse as JSON. The feature offering this trade is called fine-grained tool streaming.